**How long did Legora take to get Claude working in its product?**

Not long, by its CEO's account. Max Junestrand, who leads the legal technology company Legora, said in Anthropic's customer story: "We are very familiar with AI implementation, so we were up and running with Claude in no time at all." He credited the speed to Legora's existing familiarity with implementing AI. The story adds that the rapid deployment let Legora start enhancing its platform immediately and get new capabilities into lawyers' hands faster.